A request that arrives without a token, with a bad token, from an unmapped agent, for an unknown service, or for a service whose downstream credential is missing is refused in every case by Anthropic's reference gateway for Claude Tag. Callers get generic error responses that do not repeat anything from the token, and subjects appear in the authorization log only for tokens that passed verification. This fail-closed behavior is a listed security property of the Claude Tag Custom Gateway sample (anthropics/claude-tag-wif-gateway-sample on GitHub).